**`webhook-signature`: the `v1,` HMAC in MCP Events**

`webhook-signature` carries the signature of a webhook delivery in the MCP Events extension (SEP-3415, created 2026-10-05). It is computed as follows, then base64-encoded and prefixed with `v1,`:

```
HMAC-SHA256(secret, webhook-id + "." + webhook-timestamp + "." + body)
```

`secret` is the base64-decoded bytes of the value after the `whsec_` prefix. The `webhook-id + "." + webhook-timestamp + "."` part is UTF-8. `body` is the raw HTTP request body exactly as received. Receivers MUST compute the HMAC over those raw bytes and never over a re-serialized JSON object.